`subagents.enabled.predefined_agents` lists the agents that a Claude Managed Agents agent can delegate to, and `workflows.enabled.predefined_agents` lists the agents that a workflow can use. In the Anthropic Terraform provider, both belong inside the `multiagent_20261001` object of the `multiagent` argument on the beta resource `anthropic_beta_agent`. The two settings have an identical shape:

```hcl
subagents = { enabled = { predefined_agents = [...] } }
workflows = { enabled = { predefined_agents = [...] } }
```